After running a tool, a Model Context Protocol (MCP) 2026-07-28 server reports the unstructured output as a list of `ContentBlock` objects in `content` and labels the result with the string `resultType`. Those two fields are mandatory. The server may add metadata in `_meta` (type `ResultMetaObject`), a structured value in `structuredContent`, an error flag in `isError`, and other string-named keys beyond these. This object, returned for `tools/call`, is the `CallToolResult`.